Writing an Apex class, a trigger, a test class or a batch job for Salesforce is the kind of task that one skill in the Cirra AI Salesforce Admin plugin is intended to handle. That skill both generates Apex code and reviews it, works through the Cirra AI MCP Server, and, as its Claude marketplace listing states, applies 2026 best practices and 150-point scoring. It is called sf-apex.